**Tool search tool: context savings**

In token terms, Claude Platform's tool search tool typically removes over 85 percent of the context that tool definitions would otherwise occupy. The saving comes from loading only the 3–5 tools that a Claude 4.5 or later model needs for a given request. For a sense of the baseline, a typical multiserver setup combining GitHub, Slack, Sentry, Grafana and Splunk can consume about 55k tokens in definitions before Claude does any work. The 85 percent figure is a typical result, not a guarantee.